**`duration` on `wait` and `hold_key`**

`duration` is measured in seconds and ranges from 0 to 30 on both members of the Claude API's browser use tool (`browser_toolset_20260801`) that use it. On `wait`, it is the length of a pause. On `hold_key`, it is how long the key or chord named in `text` stays pressed:

```json
{ "text": "shift", "duration": 2 }
```

Each member also accepts an optional `tab_id`. Claude is told about the 0 to 30 range, but the API doesn't enforce it, so the executor in your application validates the value before acting.